Before an administrator sets a group cap (a limit inherited by every member of a group) or a per-member override (one person's individual limit), a Claude Enterprise member already gets a spending number. That starting number sits under the group caps and is set on the organization's behalf under Spending defaults. Its name is the seat default limit.